`ThinkingConfigEnabled.builder().budgetTokens(N)` is how the Claude Java SDK expresses a fixed thinking budget, a set number of tokens for thinking. Its status depends on the model. On Fable / Mythos 5/5.1/5.2, Opus 4.7+ and Sonnet 5+, the budget has been removed, and a request that includes it gets a 400. On Opus 4.6 and Sonnet 4.6 it is deprecated. For all of these models the replacement is adaptive thinking, where Claude decides how much to think:

```java
.thinking(ThinkingConfigAdaptive.builder().build())
```